Claude Science handles protein and chemistry analysis, according to Anthropic's product guide. Its protein use cases are proteomics quantitation and interpretation, protein structure prediction and homolog search. Its cheminformatics use cases are ADMET prediction (absorption, distribution, metabolism, excretion and toxicity), similarity search and structural alert flagging. The guide lists both groups under the "Analyze" stage of the research lifecycle.